The rubric is a mandatory part of defining an outcome, a session's target result, in Claude Managed Agents (beta). It is written in markdown and describes scoring criterion by criterion. A rubric for a DCF model groups bulleted criteria under headings, as in this excerpt:

```markdown
# DCF Model Rubric

## Revenue Projections
- Projects revenue for at least 5 years forward

## Discount Rate
- WACC is calculated with stated assumptions for cost of equity and cost of debt

## Output Quality
- Key assumptions are on a separate "Assumptions" sheet
```